# Helpers around the Claude Code prompt input

In an interactive Claude Code session, several features act in or next to the prompt input. They differ in what triggers them and in what text they look at.

Emoji shortcodes respond to a colon. A complete shortcode becomes an emoji the moment its closing colon is typed, so `:heart:` turns into ❤️. For a name you only partly remember, a colon and two or more characters, as in `:hea`, bring up a popup of suggestions, and `Tab` or `Enter` accepts the highlighted one. The shortcode has to be at the start of the input or after a space, so a colon within a word or URL opens nothing.

Spell checking, which is off by default, underlines misspelled words as you type. Its view is limited to the input box and excludes Claude's replies and your files. It is inactive in shell mode, `Ctrl+R` history search, voice dictation, and screen reader mode.

"You should know" looks at the conversation. It is a built-in mod, meaning a plugin built into Claude Code, and it needs v2.1.287 or later and is off by default. A side agent rereads the conversation during longer tasks and may show a note above the input. Those checks count toward your plan's usage limits or your API costs. To stop them, run `/plugin disable cc-plugin-you-should-know@builtin` or use the **Built-in** tab in `/plugin`. A note offers another route: pick **Dismiss** without first opening **Learn more**, and the `Dismissed.` line offers **Turn off suggestions** until it clears 20 seconds later.